**Q: The solicitation closes in three weeks. That's three weeks to write, so plenty of time?**

It is less than that. The grant-rfp-writer skill in Anthropic's Small Business plugin includes a go/no-go reference for deciding whether to bid, and it states that "A three-week window is not three weeks of writing time."

Its advice is to count backwards from the submission deadline and include the tasks that are not drafting. The examples it gives are routing documents for signature, getting a partner's letter of support, and tracking down an audit copy that someone has to find. What remains after those are scheduled is the time available for writing.